# Troubleshooting: a Claude Sonnet 5.5 agent shows nothing for long stretches

**Symptom.** Users of a chat product built on the Claude API see little or no output while Claude Sonnet 5.5 works through many tool calls. Check these causes in order.

**1. The client hides the notes.** The model's longer notes between tool calls are delivered as progress-update `thinking` blocks, and their text is empty while `thinking.display` is at its default. Rendering only `text` blocks misses them. If you use adaptive thinking, set `display` to `"updates"` (`display_` in Ruby, `Display` in C# and Go), and send this beta header:

```text
anthropic-beta: thinking-display-updates-2026-08-18
```

Then show each `thinking` block that has text.

**2. The prompt suppresses updates.** Search the system prompt for wording like "hold all findings for the final response" and delete it. If you want updates at fixed moments, request them there, for instance one line on the plan before the first tool call and a brief recap at the end. Claude Sonnet 5.5 follows such requests, which are most useful in human-in-the-loop work.

**3. The turn is still too quiet.** Your harness, the code that runs the tool loop, can nudge the model. Count the tool-calling steps in a row that produce neither text nor a progress update. Once several pass, say five, add a one-turn reminder after the newest tool results, sent as a turn-scoped system message (in beta):

```text
The user hasn't heard from you in a while: say in a few words what you're doing, then continue.
```

Give up after two or three reminders if nothing changes, since the model can regard frequent harness text after tool results as a possible prompt injection. Keep every reminder in the history of later requests, which leaves the prompt cache and preserved thinking intact.